**Waiting for a plugin scan to finish**

A release pipeline that waits on a content scan needs its own cutoff, such as 15 minutes, because the Plugins API for Claude Enterprise organizations defines none. The wait is usually short, about 1–2 minutes for most scans. Polling applies only if `content_scan` is not `null`, and it ends once `content_scan.status` reads something other than `processing`. Repeat this read at 30-second intervals:

```
GET /v1/organizations/plugins/{plugin_id}/versions/{version}
```